A fleet-maintenance vendor on Google Cloud wants mechanics to see step-by-step status notes from Claude Mythos 5.2, and asks whether the choice between the Anthropic managed and Google managed offerings matters.

For this feature it does not. Progress updates, the short notes that Claude writes between tool calls, are in beta on the Messages API with the same nine models on five platforms: the Claude API, Claude Models on Google Cloud (Anthropic managed), Claude Models on Google Cloud (Google managed), Microsoft Foundry (hosted on Anthropic) and Amazon Bedrock (bedrock-runtime). The models are Claude Fable 5.2, 5.1 and 5, Claude Mythos 5.2 and 5.1, Claude Opus 5.6 and 5.5, and Claude Sonnet 5.6 and 5.5.

Each request sets `thinking.display` to `"updates"` and sends the beta `thinking-display-updates-2026-08-18`. On bedrock-runtime, the beta goes in the request body's `anthropic_beta` array.